A landscaper added ten contacts to HubSpot but has never logged an email, call or visit for any of them. He asks for a list of who to call first and expects the name at the top to mean something.

The HubSpot scoring reference of the lead-triage skill, in Anthropic's Small Business plugin, warns about this case. A CRM with no logged engagement scores every lead the same; its example is ten leads with ten identical composites of 0, the composite being each lead's 0–100 total. Sorting identical scores produces an arbitrary order, so the first name would have no better claim than the last. The reference says that presenting such an order as a priority list "is worse than saying nothing", and it has Claude check for flat scores before showing any ranked list.